The safe area is the region where an MCP App, an interactive interface in a Claude conversation, should render its interactive portion. Staying inside it keeps Claude's mobile navigation bar and chat input from obscuring the app and respects the chat screen's content margins. Anything rendered outside the safe area can't be interacted with, such as a button positioned under the mobile navigation bar.